A geologist at a mining company asks the helpdesk why her Claude usage is capped at a particular figure. The support tool already lists what limit applies to each employee, and her row contains an identifier beginning with `spl_` that the developer wants to make clickable.

That identifier is the `spend_limit_id` in her effective spend limit row, which the Spend Limits API returns from `GET /v1/organizations/spend_limits/effective` for Claude Enterprise organizations. It points to a configured spend limit, and `GET /v1/organizations/spend_limits/{spend_limit_id}` returns that one row. The click handler needs an Enterprise Admin API key with the `read:spend_limits` scope and no write access.

Using the Python SDK:

```python
import anthropic

client = anthropic.Anthropic()

spend_limit = client.beta.organization.spend_limits.retrieve(
    "spl_01AbCdEfGhIjKlMnOpQrSt"
)
print(spend_limit.id, spend_limit.amount or "none")
```